**Authorizing a Managed Agents worker on Google Cloud**

Your custom worker executes an agent's tool calls locally, so store its Google Cloud credentials out of reach of those calls. As for what the credentials may do, one grant is enough. For self-hosted sandboxes in Claude Managed Agents (beta) on Claude Models on Google Cloud (Anthropic managed), all the permissions a worker requires come in a single role, given to the worker's identity on the project: `roles/claude.user`.